The `effort` parameter on Claude Opus 4.8 sets how much effort the model puts into a response, and its default value is `high`. Anthropic's changelog states that this default applies on every surface, naming Claude Code and the Messages API as two of them. A developer who leaves `effort` unset when using `claude-opus-4-8` therefore gets the `high` setting.